A learning and development coordinator at a bank wants course sign-ups for Claude training to be handled by the same Java integration that already talks to Anthropic's API. The developer she asks finds nothing for it in the SDK version the team pinned, 3.24.0, and considers writing separate request code.

Upgrading is the better first step. Version 3.26.0 of the Anthropic Java SDK (anthropic-sdk-java), released 2026-12-21, added API support for Academy enrollments, so the integration needs that version or a later one to work with them through the SDK.

Before bumping the dependency, the developer checks one other change in the same release: 3.26.0 removed the endpoint that deletes Admin API keys. If any part of the integration deletes those keys, that step has to be taken out.